An environment variable credential in self-hosted Claude Managed Agents lets an agent's commands call a service without the secret being stored in the sandbox. The sandbox holds only a placeholder. The egress gateway, a proxy between sandboxes and the internet, puts the real value into requests that go to the hosts listed on the credential.